Before drafting anything to an inbound lead, Claude is told to look at the thread, because it must never post a reply beneath one a human has already sent. Length then follows the prospect's own style, or register: someone who sent three words receives something brief, while a detailed inquiry earns a fuller response. Anthropic's Small Business plugin lists both instructions among the rules for every reply in its speed-to-lead skill.